**When Claude's message never reached a thread**

Claude in a Cowork project's chat sometimes writes to the project's threads, and such a message may not arrive if the user pauses the project at that very moment. Claude finds out about the missed delivery and is able to resend once the user chooses **Resume**, the counterpart of **Pause project**. This holds for organizations with the project coordinator on that run Claude Desktop with their own model provider.